The session `status` field, named `Status` in C# and Go, changes shape while an agent is paused on a self-hosted Claude Managed Agents server. For every session of that agent that hasn't ended, the response holds an object like the agent's own status object where a string would otherwise be. Code that reads the field through the C#, Java, PHP, Ruby or Rust SDK can get an error thrown.